**Decision guide: does the Anthropic and Mesh-AI webinar on agents match your question?**

"Building with Claude in Europe: Agent Fundamentals" is an on-demand webinar from Anthropic and Mesh-AI about building production-ready AI agents with Claude. Its listing calls it a technical deep-dive. The cases below match common needs to the topics that the webinar lists.

- **If you want to see how agents are developed,** the webinar uses hands-on demos to teach the technical fundamentals of agent development.
- **If you have an agent and need to judge how well it works,** the relevant topic is evaluation. The webinar presents practical approaches for assessing agentic capabilities and for making sure that your agents meet performance benchmarks.
- **If you are moving toward production,** it explains how you can put Claude Agents to use in production, and one of its stated aims is to show how agents are evaluated and deployed safely, at scale.
- **If you want to hear about other organizations' experience,** the webinar shares insights from customer deployments across Europe. These insights span deployment patterns, regulatory considerations and measurable outcomes.
- **If you are new to the subject,** the fundamentals of agentic AI are part of the webinar's scope alongside the real-world European deployments.

Two speakers are featured: Steve Bryen, who is CTO at Mesh-AI, and Adriaan Engelbrecht, who works in Applied AI at Anthropic.